The MyGeotab MCP plugin, listed in the Claude marketplace on claude.com, includes a group of tools named for reports and dashboards. Five have "Report" in the name: `GetReportData`, `GetReportSchedules`, `GetReportStorageFile`, `GetReportStorageFileFromCloud` and `GetReportTemplateWithoutDetails`. The group also includes `GetExcel`, `GetDashBoard` and `GetDashboardJson`. The two dashboard names differ in capitalization, since only `GetDashBoard` has a capital B.